# Troubleshooting: the Linux managed settings file for Claude Desktop on Claude for Government

On Linux, Claude Desktop learns about Claude for Government from one JSON file, `/etc/claude-desktop/managed-settings.json`. When a Linux device is not connecting as intended, compare the file against each item below.

**Contents and nesting.** The keys belong at the top level of the object:

```json
{
  "bootstrapUrl": "https://<claude-for-government-host>/gateway-api/user/bootstrap",
  "disableDeploymentModeChooser": true
}
```

**Value types.** Settings copied from a Windows or macOS profile may carry `"true"` in quotes, because those platforms write every value as a string. The Linux file uses native JSON types, so `disableDeploymentModeChooser` takes the bare boolean `true`.

**App version and `deploymentMode`.** The `deploymentMode` key, set to `3p`, keeps the app on Claude for Government and is required on Claude Desktop 4.16336.0 or later. Earlier versions rely on `disableDeploymentModeChooser` instead. On Linux the timing matters: versions before 4.16336.0 treat a key they don't recognize in this file as an error. Check the installed version first.

* Below 4.16336.0: leave `deploymentMode` out of the file.
* At 4.16336.0 or later: add it and keep the other two keys.

```json
{
  "bootstrapUrl": "https://<claude-for-government-host>/gateway-api/user/bootstrap",
  "disableDeploymentModeChooser": true,
  "deploymentMode": "3p"
}
```

**File type and ownership.** The path must be a regular file; a symlink does not qualify. Root must own both the file and the `/etc/claude-desktop` directory, and neither may be writable by group or by others.